To learn where traffic from an Anthropic-hosted browser originates when a Claude product is carrying out a user's task, a website owner can consult a published list of IP addresses. Those addresses may be different at a later date, so a copy of the list can go stale. Anthropic publishes them under the Claude-Agent label at https://claude.com/.well-known/sail.